More than 700 actions for GoHighLevel, spanning contacts, conversations, calendars, deals, workflows, invoices, emails, social posts and other areas, make up the full set of MakeBox tools for that platform. By the account of its Claude marketplace listing, this whole set, and not only the lead follow-up part, comes with the plugin Lead Follow-Up for GoHighLevel.